**Q: I'm parsing the `contents` array from `readMcpResource()` in the TypeScript Agent SDK. Is it exactly what the MCP server sent, and where do binary data and the CSP and permissions info end up?**

It's nearly what the server sent. Each entry is one of the server's content items, except that any `_meta` key beginning with `com.anthropic/` is removed, because that prefix is reserved for Claude Code.

A binary item arrives in the `blob` field as base64 data. An MCP Apps server places the resource's `ui.csp` and `ui.permissions` in the entry's `_meta` field, so read them from there.

Treat the contents as untrusted third-party HTML and render them in a sandbox. The method requires TypeScript Agent SDK v0.3.280 or later and is available when the init message's `capabilities` list `mcp_read_resource_v1`.